Support tickets at a tutoring marketplace say only "could not create Zoom call," and the on-call engineer cannot tell a badly formed request from a wrong account. He wants logs that point to the cause.

The meeting lifecycle example in the Zoom plugin, from Anthropic's knowledge-work-plugins repository, sorts failures of its `createMeeting` helper by the text of the error message:

```javascript
try {
  await createMeeting(accessToken, meetingData);
} catch (error) {
  if (error.message.includes('Invalid field')) {
    console.error('Validation error:', error);
    // Check start_time format, type value, etc.
  } else if (error.message.includes('User does not exist')) {
    console.error('Invalid userId');
  } else {
    throw error;
  }
}
```

A message with `Invalid field` is treated as a validation error, so he should inspect things such as the `start_time` format and the `type` value. One with `User does not exist` means the `userId` is invalid. Anything else is rethrown instead of being handled in this block.